**Writing a local test script for Claude Managed Agents. Anything worth logging right after the session is created?**

Log the session's Console link. Each Managed Agents session (one running instance of an agent inside an environment) has a live view in the Anthropic Console, where tool calls and messages appear in real time. Clicking a printed link lets you follow the run without writing code to parse the event stream. In TypeScript:

```ts
const session = await client.beta.sessions.create({
  agent: agent.id,
  environment_id: environmentId,
});
console.log(
  `https://platform.claude.com/workspaces/${workspace}/agents/sessions/${session.id}`,
);
```

Python scripts can do the same with `print`. Set `workspace` to `default` only when your API key belongs to the organization's Default workspace. For any other workspace, use that workspace's ID.